**spiffe-helper as a system service**

spiffe-helper takes the form of a system service on virtual machines and bare-metal hosts, running alongside the workload. Its task for Claude API Workload Identity Federation is to obtain a JWT-SVID (the workload's signed SPIFFE JWT) from SPIRE Agent, save it to a file, and refresh it before expiry. The service and the workload are both pointed at one shared directory, where the helper writes the token file and the workload finds it.